**Worked example: reading `src/index.ts` in the Cloudflare Workers MCP scaffold**

The `build-mcp-server` skill in Anthropic's mcp-server-dev plugin shows this file for an MCP (Model Context Protocol) server on Cloudflare Workers. It replaces the calculator example in Cloudflare's `remote-mcp-authless` template.

```typescript
import { McpServer } from "@modelcontextprotocol/sdk/server/mcp.js";
import { McpAgent } from "agents/mcp";
import { z } from "zod";

export class MyMCP extends McpAgent {
  server = new McpServer(
    { name: "my-service", version: "0.1.0" },
    { instructions: "Prefer search_items before get_item — IDs aren't guessable." },
  );

  async init() {
    this.server.registerTool(
      "search_items",
      {
        description: "Search items by keyword. Returns up to `limit` matches.",
        inputSchema: {
          query: z.string().describe("Search keywords"),
          limit: z.number().int().min(1).max(50).default(10),
        },
        annotations: { readOnlyHint: true },
      },
      async ({ query, limit }) => {
        const results = await upstreamApi.search(query, limit);
        return { content: [{ type: "text", text: JSON.stringify(results, null, 2) }] };
      },
    );
  }
}

export default {
  fetch(request: Request, env: Env, ctx: ExecutionContext) {
    const url = new URL(request.url);
    if (url.pathname === "/mcp") {
      return MyMCP.serve("/mcp").fetch(request, env, ctx);
    }
    return new Response("Not found", { status: 404 });
  },
};
```

`MyMCP` extends `McpAgent`, Cloudflare's wrapper from `agents/mcp`, and its `server` property holds an SDK `McpServer`. The constructor receives the name and version first and an `instructions` string second.

Tools are registered inside `async init()`. Each `registerTool()` call has three parts: the tool's name, a config object and an async handler. The config carries a `description`, an `inputSchema` written with zod and `annotations`, here `readOnlyHint: true`. The handler returns a `content` array holding a text item. In this example `limit` is an integer from 1 to 50 with a default of 10. The call is the same one used in the skill's Express scaffold, because both work with an identical `McpServer` instance.

The default export does the routing. A request whose path is `/mcp` goes to `MyMCP.serve("/mcp").fetch(request, env, ctx)`, and every other path receives a 404 response with the body "Not found".